Create once, reference by ID: that is the pattern for agents in Claude Managed Agents. An agent does not need rebuilding for each piece of work, since it persists after creation. A production Python service therefore makes its agent during setup, records the returned ID, and hands that ID to `client.beta.sessions.create` whenever a request needs a session. The call to keep away from the request path is `client.beta.agents.create`.